**Q: There must be a PagerDuty endpoint that returns one user's log entries, right? I want to see what a teammate did during their shift.**

No such endpoint exists. The pagerduty-api skill's reference in Anthropic's claude-tag-plugins repository states that there is no per-user log-entries endpoint. The way to see what a user did is to list the account-wide log entries over a time window and then filter the results yourself:

```
GET /log_entries?since=...&until=...
```

Set `since` and `until` to cover the shift. Once the entries come back, keep those whose `.agent.id` matches the user you are interested in. That filtering on `.agent.id` is done client-side, in your own code.